**Q: I found one preprint I care about. Can Claude tell me who to contact, who paid for the work, and whether it ever came out in a journal?**

All three are available through the `get_preprint` tool of Claude's bioRxiv connector, which reaches the bioRxiv and medRxiv preprint servers. For a specific preprint, the tool retrieves comprehensive metadata:

- the full abstract
- contact information for the corresponding author
- funding details
- license information
- the PDF URL
- whether the preprint has been published in a peer-reviewed journal

The last item matters because preprints themselves are not peer-reviewed, so it tells you whether a reviewed journal publication of the work exists.